**Q: My Zoom CoBrowse SDK integration isn't working, and I have no idea where to begin. What should I check first?**

The troubleshooting guide in the cobrowse-sdk skill of the Zoom plugin for Claude lists four quick diagnostics:

1. Ensure that the SDK script or package is loaded.
2. Verify role-specific JWT (JSON Web Token) generation on your server.
3. Validate token expiry and clock skew, meaning a difference between the clocks of the systems involved.
4. Confirm the session PIN flow between the customer and the agent.

The last check concerns the handoff between the two roles. In the guide's model, the customer's start/share action creates the PIN and session, and the agent then joins using that information.